A moderation dashboard for an online tutoring service lets reviewers open messages that were flagged. It reads them by sending an access token. When reads begin failing with 401, the on-call developer searches the configuration for an API key to rotate and finds none on that code path.

Nothing is missing from the configuration. In the Claude Compliance API, a flagged message read that sends an access token needs no API key. Such a read returns a 401 error when the token is invalid, expired, or revoked.

This differs from the other 401 case, in which a Compliance Access Key (`sk-ant-api01-...`) or Admin API key (`sk-ant-admin01-...`) fails to authenticate. For the dashboard's token-based read, the thing to investigate is the access token: whether it is valid, whether it has expired, and whether it was revoked.